**A pair-programming agent with two complaints about summaries**

Users of a coding agent on Claude say the session stalls while history is condensed, and that the last few exchanges come back paraphrased. Each complaint has a matching variant of on-demand compaction (beta header `compact-2026-09-04`, select models). For the stall, the conversation can carry on while the summary is written, which is compaction in the background. For the paraphrase, the last turns can be left word for word, which is compaction that keeps recent turns. Combining both is allowed. If the agent sends thinking blocks back with either one, the topic of compaction and preserved thinking applies.